Limble, according to the Claude for Manufacturing `custom-connector` skill, already publishes a hosted MCP. That puts it at Tier 1 of the skill's access ladder, the vendor MCP rung, with nothing to build. It is not one of the plugin's four supported connectors, so it is added for the individual plant. The connection gives assets, work orders and maintenance history in real time. The skill names one limit: write scope for closing out work orders isn't confirmed publicly. The plan is therefore for the `breakdown-diagnosis` skill to draft an update that the technician applies, without updating the ticket itself.